# The Stripe Connector in the Claude Marketplace

The Claude marketplace lists a Stripe connector at claude.com/marketplace/plugins/stripe-connector. Its one-line description reads "Payment processing and financial infrastructure tools," and an "Add to Claude" link on the listing lets a user add it to Claude.

Behind the connector is the Stripe Model Context Protocol (MCP) server. According to the listing, this server defines a set of tools for AI agents, and those tools serve two purposes. The first is interacting with the Stripe API, the application programming interface through which software works with Stripe. The second is searching Stripe's knowledge base, which includes documentation and support articles.

Eleven tools appear on the Stripe listing, in this order:

1. `stripe_implementation_planner`
2. `send_stripe_mcp_feedback`
3. `search_stripe_documentation`
4. `stripe_api_search`
5. `stripe_api_details`
6. `stripe_api_read`
7. `stripe_api_write`
8. `get_balance_summary`
9. `stripe_analytics`
10. `list_available_accounts_or_orgs`
11. `manage_stripe_accounts`

The list opens with `stripe_implementation_planner` and closes with `manage_stripe_accounts`. Each entry is written in lowercase with underscores between the words. The marketplace page gives these identifiers by name only, so its sentence about the Stripe API and the knowledge base is the listing's account of what AI agents can do with the set as a whole.